**What `createSdkMcpServer()` hands back (TypeScript Agent SDK)**

To run an MCP server in-process, a TypeScript Agent SDK app calls `createSdkMcpServer()` and places the result under `mcpServers`. The returned object has `type: "sdk"`, the server's `name`, an `McpServer` in `instance`, and optionally a `timeout`. Per-tool permission policies are something the developer adds afterward, as `McpServerToolPolicy` entries in a `tools` list, on Agent SDK v0.3.301 or later. The type describing this object is `McpSdkServerConfigWithInstance`.

```typescript
// deleteRecord is a tool defined with tool()
const records = createSdkMcpServer({ name: "records", tools: [deleteRecord] });
const options = { mcpServers: { records } };
```